# Why there is no single throughput number

Yusuf, an operations lead at a tutoring company, is asked by finance for "our Claude request ceiling." His product sends live requests to a model, queues bulk jobs, uploads files and uses web search, and he assumed one figure covered all of them.

Claude API rate limits don't work that way. They are set per organization and arranged in groups. A group covers either a model family or another part of the API, such as `batch`, `files` or `web_search`. In the Claude Cookbook's sample organization, the `batch` group allowed 4,000 requests per minute, while the group covering `claude-sonnet-5` allowed 10,000; those are that example's values.

Yusuf should report limits group by group. The Admin API returns all of them through `client.beta.organization.rate_limits.list()` in the Python SDK (`anthropic>=1.1.0`), using an `org:admin` OAuth token or an Admin API key. The Admin API isn't available for individual accounts.